**Just signed up for the Claude API. Is there an application step before I can use the 5.2 models?**

That depends on which of the two you want. Claude Fable 5.2 has no application step: all Claude API customers can call it with the model ID `claude-fable-5-2`. Claude Mythos 5.2, model ID `claude-mythos-5-2`, has the same capabilities but is limited to organizations that Anthropic has verified through one of its verification programs. The Cyber Verification Program is one example. If your organization wants Claude Mythos 5.2, it has two routes for requesting access: apply to the program that covers its use case, or contact its account team.